A car rental company runs two assistants on Microsoft Foundry with Claude Opus 5.5: one for counter staff, where customers are waiting, and one that summarizes damage reports overnight. Planning the move to Claude Opus 5.6, an engineer combs the request bodies for whatever controls response speed and finds nothing to edit.

On Microsoft Foundry, the deployment sets the speed, in place of the `speed` parameter that selects fast mode in Messages API requests. Picking a speed therefore means picking which deployment to call. When migrating from Claude Opus 5.5, the choices are:

- **Standard speed:** use a `claude-opus-5-6` deployment.
- **Fast mode:** keep the `claude-opus-5-5-fast` deployment.

The engineer points the damage report summaries at a `claude-opus-5-6` deployment. The counter assistant remains on `claude-opus-5-5-fast` so that it keeps fast mode.